A site reliability engineer at a news agency is retiring an old summarization bot. He needs to inspect the bot's membership in a Claude API workspace, remove it, and adjust the membership of the bot that replaces it.

The Claude API's beta organization endpoints address one service account workspace member by workspace ID and service account ID:

```
GET    /v1/organizations/workspaces/{workspace_id}/service_accounts/{service_account_id}
POST   /v1/organizations/workspaces/{workspace_id}/service_accounts/{service_account_id}
DELETE /v1/organizations/workspaces/{workspace_id}/service_accounts/{service_account_id}
```

He retrieves the old bot's membership with `GET` and deletes it with `DELETE`. For the replacement, `POST` performs the update. All three calls require an OAuth access token with the `org:admin` scope, obtained from `ant auth login --scope org:admin` or a workload identity federation rule. An Admin API key is not accepted for any of them.